A team may want Claude to be mention-only in one Slack channel and ambient in another. Claude Tag allows that, because the mode is set channel by channel, and written instructions further shape how it behaves. To pick between ambient and mention-only, open that channel's `Configure` page and use the choice labeled `How Claude participates`.